A radio station's C# tool writes song introductions with Claude, and it has to switch from an API key to a token in two places. One edits an options object that the code constructed. The other copies an existing client.

C# SDK v13 handles these differently. In `ClientOptions` that you built yourself, setting a second credential throws an `ArgumentException`. Set the old one to `null` first, since `null` doesn't count, and then assign the new one.

With `WithOptions`, a credential passed in the modifier replaces the client's, whatever kind it was. `AuthToken = token` is enough there, and `ApiKey = null` isn't needed beside it.

Cloud platform clients are the exception. Their releases that depend on v13 ignore an `ApiKey` or `AuthToken` set through `WithOptions`, and they keep the credentials that they were built with.